Vaults are the secure store for environment variables and credentials in Claude Managed Agents. At runtime, an agent accesses secrets such as API keys as environment variables. This lets it authenticate CLI tools and other services without credentials being hardcoded into prompts or code. Anthropic released environment variables in vaults as a public beta.